**Q: What are the exact tool names on the analytics side of the Conductor MCP server for Claude?**

The Conductor listing in the Claude marketplace names these tools for its MCP (Model Context Protocol) server, which retrieves metrics on a brand's visibility, sentiment and rankings in traditional and AI search:

- `ai_brand_insights`
- `ai_citation_insights`
- `keyword_insights`
- `tracked_configs`
- `ai_query_fan_out_insights`

Three more tools share the `pages_` prefix: `pages_discovery`, `pages_detail` and `pages_trends`. The listing gives the names only, without parameters or per-tool descriptions. These eight come first in a list of 24 tools, and the remaining names refer to things such as content briefs, drafts, internal links and content profiles.